An application that registers an OpenTelemetry tracer provider can receive a span for every request that Anthropic's Rust SDK (beta) makes to the Claude API. The application supplies the provider, and the SDK sends its spans there. This behavior is opt-in through a Cargo feature of the `anthropic` crate, and the feature's exact name is `opentelemetry-0_33`:

```bash
cargo add anthropic --features opentelemetry-0_33
```

For the setup steps, look up `telemetry` at https://docs.rs/anthropic.